**Something else may already own `/mnt` on your Mac**

Another piece of setup on a Mac may have claimed `/mnt` before you prepare it for memory stores in self-hosted Claude Managed Agents (beta). In that case `/etc/synthetic.conf` has a line starting with `mnt` that differs from the expected one, and you must stop. Two other states need attention. The expected entry may be there already, displayed as `mnt^ISystem/Volumes/Data/mnt$`, leaving nothing to add. Or the last line may be unterminated, which `echo | sudo tee -a /etc/synthetic.conf` fixes ahead of the edit. Telling these apart takes visible tabs (`^I`) and line ends (`$`):

```bash
cat -et /etc/synthetic.conf
```